# Troubleshooting Claude Code jobs in GitLab CI/CD

These entries apply to Claude Code for GitLab CI/CD, currently in beta.

## The job installs Claude Code but can't find the `claude` command

The installer writes the `claude` executable to `~/.local/bin`. In the `node:24-alpine3.21` image used by the quick-setup job, that directory is missing from PATH. Compare your `before_script` with this one and confirm that the export follows the install:

```yaml
before_script:
  - apk update
  - apk add --no-cache git curl bash
  - curl -fsSL https://claude.ai/install.sh | bash
  - export PATH="$HOME/.local/bin:$PATH"
```

## Commenting `@claude` does nothing

Mention-driven triggers are an optional addition that you enable yourself. Check two things. First, the project needs a webhook for "Comments (notes)" that points to your event listener. Second, when a comment contains `@claude`, that listener has to call the pipeline trigger API and pass variables such as `AI_FLOW_INPUT` and `AI_FLOW_CONTEXT`.

## The `AI_FLOW_*` variables are empty

`AI_FLOW_INPUT`, `AI_FLOW_CONTEXT` and `AI_FLOW_EVENT` are meant for runs invoked through web or API triggers that carry a context payload. The quick-setup job prints all three, so its log shows what arrived:

```yaml
- echo "$AI_FLOW_INPUT for $AI_FLOW_CONTEXT on $AI_FLOW_EVENT"
```

Blank values on a comment-triggered run are a reason to inspect which variables the listener sent with its trigger call.

## The problem persists

GitLab maintains this integration. Support goes through issue 573776 in the gitlab-org/gitlab project: https://gitlab.com/gitlab-org/gitlab/-/issues/573776.